**My understanding was that Claude's prompt cache has to be refreshed on a timer or it dies. I've scheduled warm-ups nonstop. Overkill?**

That depends on your traffic gaps. A scheduled re-warm, a repeated `max_tokens: 0` request, is needed only when gaps between requests run longer than the cache's TTL, or time to live. If real requests come in more often than every 5 minutes, they keep the cache warm on their own, and you should remove the timer.

Bursty traffic with long idle stretches is the case that needs attention, for example a support tool that sits quiet between shifts. There you have two options: re-warm at an interval just under the TTL, or switch to `ttl: "1h"` and re-warm less often.